**Billing currency after Anthropic adds Japanese consumption tax**

Japanese customers of Anthropic keep the billing currency they already have when the 10% Japanese consumption tax (JCT) begins on April 1, 2026; adding the tax does not switch it. The tax amount itself is stated in Japanese Yen (JPY). The document where that yen figure appears is the Tax Qualified Invoice, abbreviated TQI.